Birdwatchers upload large photos to a species-identification app, and its developer wonders why picture-heavy requests got more expensive after moving from Claude Haiku 4.5 to Claude Haiku 5.5.

The two models shrink oversized images at different thresholds, set by their image tier. Visual tokens are the tokens that an image costs.

| Model | Tier | Downscales above |
| --- | --- | --- |
| Claude Haiku 5.5 | High-resolution | 2,576 pixels on the long edge or 4,784 visual tokens |
| Claude Haiku 4.5 and earlier Haiku models | Standard | 1,568 pixels on the long edge or 1,568 visual tokens |

Since Claude Haiku 5.5 has the higher limits, a large image can count as more tokens there. One that measures 2,000 by 1,500 pixels costs about 2.5 times as many visual tokens as on Claude Haiku 4.5. The developer should redo the app's cost estimates with counts measured on `claude-haiku-5-5`.